Two short remarks go with the documents of a social studies lesson: which collections likely hold the recommended sources, and any coherence flag concerning the prior knowledge the lesson assumes. Among those documents is a table with columns for the student, evidence of thinking and the instructional move, built as a `fill_table` with headers `[Student, Evidence of thinking, Instructional move]` on the layout from `references/math.md`. That table belongs to the observation template that Claude is instructed to produce under Anthropic's `k12-lesson-plan-creation` skill.